**`search_result` and `SearchResultBlockParam`: API name and Go name**

`search_result` is the Claude API's name for the content block type that passes retrieved text to Claude in retrieval-augmented generation (RAG) with citations. RAG means fetching relevant text first and giving it to the model along with the question. The Anthropic Go SDK models this block as the struct `anthropic.SearchResultBlockParam`, so the snake_case name and the Go type refer to the same thing.

```go
result := anthropic.SearchResultBlockParam{
    Source:  "https://docs.example.com/limits",
    Title:   "Upload limits",
    Content: []anthropic.TextBlockParam{{Text: "Uploads are checked on arrival."}},
}
```